A developer looking for a template for a new Python tool in Anthropic's agent-sdk-workshop can copy a short pattern: put the Agent SDK's `@tool` decorator over an async function, pull inputs out of the `args` dict with defaults, and wrap the answer with the workshop's `_text_result` helper. The workshop demonstrates this with a mocked Slack notification tool, `send_slack_message`, which sends no real message.

```python
@tool(
    "send_slack_message",
    "Send a message to a Slack channel. Use for notifications and alerts. "
    "Returns confirmation, does not wait for replies.",
    {"channel": str, "message": str},
)
async def send_slack_message(args: dict) -> dict:
    channel = args.get("channel", "")
    message = args.get("message", "")

    # For the workshop: mock it. In production: call the Slack API here.
    return _text_result(
        f"[MOCK] Would have posted to #{channel}:\n{message}"
    )
```